**Timeline: how the integration-management tracker lays out dates after closing**

The integration-management skill in Anthropic's claude-for-legal repository (corporate-legal plugin) holds two kinds of dates in its tracker file, `~/.claude/plugins/config/claude-for-legal/corporate-legal/deals/[code]/integration-tracker.yaml`, which is created on `--init`. Phase targets are calculated from the close date, while key purchase agreement (PA) dates are recorded in a separate block.

Take a hypothetical deal that closes on 2025-03-03. Its four workplan phases would fall as follows.

| Phase | Rule | Target date |
|---|---|---|
| `day_1` | close + 7 days | 2025-03-10 |
| `day_30` | close + 30 days | 2025-04-02 |
| `day_90` | close + 90 days | 2025-06-01 |
| `day_180` | close + 180 days | 2025-08-30 |

Despite its name, `day_1` is due a week after closing.

The `pa_dates` block records the Required Consents deadline, the date that rep survival expires, the escrow release date and any earn-out milestones. Each milestone has a measurement date and a payment date. Finance is always its owner, and legal tracks the date only.

Every workplan item placed in a phase records what its deadline rests on through `deadline_basis`, which is `pa-obligation`, `regulatory` or `best-practice`. Items also carry an owner (`legal-owns` or `legal-supports`), a workstream (`legal`, `hr`, `it`, `finance`, `real-estate` or `other`) and a priority of `critical`, `high`, `medium` or `low`. Status is `not_started`, `in_progress`, `complete`, `blocked` or `deferred`. The `blocker` field describes an obstacle, and `depends_on` holds the id of another item.

Whenever the file is written, Claude is instructed to summarize the changes and surface any new flags.